**SEP-2468: MUST for clients, SHOULD for servers**

SEP-2468, a Model Context Protocol (MCP) proposal created on 2026-03-25, assigns different requirement levels to the two sides of the issuer check. Clients MUST validate the issuer (`iss`) parameter if an authorization response provides it. Authorization servers that support MCP scenarios only SHOULD send it. The reason for the asymmetry is that not every authorization server sends the issuer parameter. The proposal notes that future SEPs and releases may turn the server-side SHOULD into a MUST.